Translators using a console tool for tricky idioms keep pasting Claude's musings into their documents, because nothing marks where the deliberation stops and the translation begins.

Headers solve it, and the Anthropic Python SDK's stream events say when to print them. A `content_block_start` event announces each new block, and `event.content_block.type` is `"thinking"` for reasoning or `"text"` for the answer:

```python
with client.messages.stream(
    model="claude-opus-5-6",
    max_tokens=64000,
    thinking={"type": "adaptive", "display": "summarized"},
    messages=[{"role": "user", "content": "Render 'break a leg' in French"}]
) as stream:
    for event in stream:
        if event.type == "content_block_start":
            if event.content_block.type == "thinking":
                print("\n[Thinking...]")
            elif event.content_block.type == "text":
                print("\n[Response:]")
        elif event.type == "content_block_delta":
            if event.delta.type == "thinking_delta":
                print(event.delta.thinking, end="", flush=True)
            elif event.delta.type == "text_delta":
                print(event.delta.text, end="", flush=True)
```

The `"display": "summarized"` setting is there because Claude Opus 5.6 returns empty thinking text by default. On that model the summary under "[Thinking...]" arrives only when its thinking block finishes.